A grant-writing assistant for nonprofits runs on Claude Fable 5.1. Drafting the budget narrative gets `high` effort and rewording a heading gets `low`, so the developer rewrites the top-level `output_config.effort` before each request. That approach has two drawbacks. A top-level change can invalidate all or part of the prompt cache. On Claude Fable 5.1 it also steers less reliably, because the earlier replies were written at the old level and the model tends to stay consistent with them.

Per-message effort, a beta feature, is the preferred route. The top-level value stays fixed, the request carries the beta header `mid-conversation-output-config-2026-07-01`, and an empty system message is appended with the new level:

```json
{"role": "system", "content": [], "output_config": {"effort": "low"}}
```

Nothing ahead of that message changes, so the cached prefix keeps matching.